**Q: I'm wary of putting `cache_control` on several blocks in my Claude Messages API request. Does each marker carry a fee?**

No. In Claude prompt caching, a cache breakpoint (a block marked with `cache_control`) is free in itself. Your bill comes from three things: cache writes, when new content goes into the cache; cache reads, when cached content gets used; and regular input tokens, for whatever is left uncached.

Going from one breakpoint to several (a request can define up to 4) leaves the price tied to the content that is actually written and read. What the extra markers give you is control: they decide which sections of the prompt can be cached independently, such as tools that rarely change and context that updates daily.